**Q: Code style in anthropic-sdk-typescript: which tools, and is there an autofix?**

The Anthropic SDK for TypeScript repository formats its code with two tools, prettier and eslint, according to its CONTRIBUTING.md. Each job has its own `pnpm` command. To lint the code, meaning check it for issues, run:

```sh
$ pnpm lint
```

An automatic fix exists as well. This command formats the code and fixes all lint issues automatically:

```sh
$ pnpm fix
```

In short, `pnpm lint` is the lint command, and `pnpm fix` is the one that does the formatting and fixing for you.